**`tasks/cancel`**

`tasks/cancel` is the method that a client sends to cancel a task in MCP Tasks, the Model Context Protocol extension for long-running operations. The client may send it at any time. Cancellation is cooperative: the server acknowledges the client's intent but has no obligation to stop the work. An acknowledged `tasks/cancel` request therefore does not guarantee that the operation has halted or that the task will end with the status `cancelled`.